**Q: I volunteer for a small charity and December fundraising is coming up. Does Anthropic have any walkthrough for running that kind of campaign with Claude?**

Yes. Claude Academy has a nonprofit marketing tutorial titled "Plan a year-end campaign with Claude." The product it uses is Claude Cowork, and the task it works through is planning a year-end campaign. The example follows an operations lead whose organization has no marketing staff and who has five hours a week for the job. You see Claude build a plan, draft the appeal, raise issues before the appeal is sent, and turn the results into a short board deck afterward.